A technical writer is asked to review the text attached to each tool in a company directory integration. Most tools have one terse line, and he needs a standard to hold them to.

Anthropic's mcp-builder skill, in the anthropics/skills repository, sets one in its Python MCP Server Implementation Guide: every tool must have a comprehensive docstring, the text block at the top of a Python function, with explicit type information. This text matters because FastMCP, the MCP Python SDK's server framework, generates tool descriptions and input schemas from function signatures and docstrings.

The sample `search_users` docstring opens with a summary that also states the tool's limits: "It does NOT create or modify users, only searches existing ones." Four labelled parts follow: Args, Returns, Examples and Error Handling. The writer can check each tool for that summary and those four parts.